A cautious systems administrator is asked to set up a creative tool for the marketing team and wants to know what its setup command will touch before he runs it. In the QuickDesign CLI (`@quickdesign/cli`), `quickdesign init` does three things, and each can be skipped independently.

The first is the doctor check, which looks for `ffmpeg` and `ffprobe`, needed for multi-segment video pipelines. If they are missing it warns and prints install hints, but it never blocks. The second is the skill install, which copies the bundled Claude Code skill into `~/.claude/skills/quickdesign/` and refuses to overwrite existing files unless `--force` is given. The third is the auth login, which opens a browser handshake and falls back to pasting into the terminal. A colleague's edited skill files therefore stay intact on a plain run:

```bash
quickdesign init
```